**Q: My MCP tool ran fine in Claude Code when the server was on my laptop. We moved it to a URL, and now the same call dies after five minutes. I thought the timeout was the same everywhere?**

The default differs by connection type. Claude Code's idle timeout is how long an MCP tool can go without sending a progress update (a short message saying how far along it is) or a result. Its default depends on how Claude Code connects to the server:

- **At a URL, over HTTP:** five minutes.
- **On your own computer, over stdio:** 30 minutes.

A tool that works silently for 10 minutes therefore finishes over stdio but times out over HTTP. Have the tool send progress updates well under five minutes apart, and it stays within both defaults.